**Finding meeting details in a Zoom event**

The fields `id`, `uuid`, `host_id`, `topic`, `type`, `start_time` and `timezone` appear inside `object` in a sample `meeting.started` event. That `object` sits in `payload` next to `account_id`, while `payload` itself is one of three top-level keys, alongside the event name `event` and the timestamp `event_ts`. A meeting's topic is therefore read like this:

```javascript
event.payload.object.topic
```

The Zoom plugin's `setup-zoom-websockets` skill states that this layout, shared with webhook events, is the format of events received over Zoom WebSockets.